Lena supervises a team of junior advisors. One of them wants to test several ways of reshaping a client's portfolio from Claude, and Lena's first concern is whether an experiment could end up buying or selling something in the account.

The tool in question is the J.P. Morgan Asset Management (55ip) connector, listed in the Claude marketplace for existing 55ip clients only. Its listing addresses her concern directly: "The 55ip MCP generates proposals only; it does not create transactions." The output is a Tax Transition Proposal, which covers scenarios for moving a client's existing holdings into a new investment strategy.

This fits one of the listing's suggested uses, exploring a transition before taking action. The junior advisor uses the proposal to evaluate alternatives and afterward decides how to proceed. Lena can tell her team that generating a proposal through the connector creates no transaction.